**`stop_details.category` across SDK languages**

`stop_details.category` gives the refusal category on a declined Claude API response. Recording it together with `model` for each refusal shows which prompts and which models produce refusals. The spelling depends on the SDK language:

| Language | Field |
|---|---|
| Java, PHP | `stopDetails.category` |
| C#, Go | `StopDetails.Category` |

In Python, the log line looks like this:

```python
if response.stop_reason == "refusal":
    print(response.stop_details.category, response.model)
```